**I've managed our Claude plan for a while, and my understanding is that when Claude does work in a Slack group DM, the charge lands on the company and not on the person who asked. Have I got that right?**

You have. Anthropic's changelog entry of October 2, 2026, which announced that Claude Tag works in Slack group DMs, puts it this way: "The work bills to your organization, not your seat." If a colleague mentions @Claude in a group DM and asks for a draft agenda, the organization is billed for that work and the colleague's individual seat is not. Claude Tag was in beta on Team and Enterprise plans as of that date.